An astronomy club's observation planner queries weather and star-catalog tools dozens of times per request and reasons after each answer. Its maintainer didn't want the agent to ever run short, so he typed an enormous number as the reasoning allowance. The Claude API refused with a 400 `invalid_request_error`:

```text
`thinking.budget_tokens` should not exceed maximum possible tokens in the context window.
```

The planner uses extended thinking, a deprecated setting with a fixed budget in `budget_tokens`, together with the `interleaved-thinking-2025-05-14` beta, which lets Claude think after tool results on certain models. With that beta, the budget has an upper bound: the size of the model's context window. His number was larger than the window. The fix is to lower `budget_tokens` to the context window size or anything below it, keeping it at 1,024 or more.